**Reference card: models, platforms, endpoint and zero data retention for strict tool use**

*Feature.* Strict tool use is enabled by setting `strict: true` on a tool definition, so that Claude's tool inputs follow the tool's JSON Schema. Its status is stable.

*Models.* There is no short list to consult. The Messages API offers strict tool use for all models, so Claude Opus 5.6 (`claude-opus-5-6`), Claude Sonnet 4.6 (`claude-sonnet-4-6`) and Claude Haiku 4.5 (`claude-haiku-4-5-20251001`) can each be given a strict tool.

*Platforms, grouped by provider.*

| Provider | Where strict tool use is offered |
| --- | --- |
| Anthropic | Claude API |
| AWS | Amazon Bedrock; Amazon Bedrock (bedrock-runtime); Claude Platform on AWS |
| Google Cloud | Claude Models on Google Cloud (Anthropic managed); Claude Models on Google Cloud (Google managed) |
| Microsoft | Microsoft Foundry |

*Endpoint covered by the data handling terms.* `/v1/messages`, the Messages API. Two statuses attach to it: qualified eligibility for zero data retention, and HIPAA eligibility on the condition that JSON schema definitions hold no protected health information (PHI).

*Zero data retention (ZDR).* Strict tool use is eligible, and the eligibility is marked "qualified". In practice:

- Prompts and Claude's outputs are not stored.
- The JSON schema is the one item that is cached, for up to 24 hours since last use.
- Restrictions apply to Covered Models.

*Reading the card correctly.* The model entry and the ZDR entry answer separate questions. Every model supports the feature, yet that support does not remove the ZDR restrictions that apply to Covered Models.